Measuring incremental marketing ROI, forecasting outcomes and optimizing budgets are the three jobs claimed by one of the marketing listings in the Claude marketplace on claude.com. The platform in question says that it does this work by pairing Causal Attribution with MMM, short for Marketing Mix Modeling. It is Lifesight, and the phrase it uses for itself is "an agentic marketing measurement platform."